# Decision Guide: Which Claude Code Setting, Flag or Variable Do You Need?

Several options added to Claude Code, Anthropic's agentic coding tool, between versions 2.1.20 and 2.1.30 are controlled in different places. This guide matches each need to its control.

**You want your own words beside the spinner.** Use the `spinnerVerbs` setting, added in 2.1.23 to make spinner verbs customizable.

**You want less motion in the interface.** Version 2.1.30 added a reduced motion mode to the config.

**You work in VS Code with a Python virtual environment.** Version 2.1.21 added automatic activation of the environment so that `python` and `pip` commands use the correct interpreter. The behavior is configurable through the `claudeCode.usePythonEnvironment` setting.

**You want `CLAUDE.md` files loaded from extra directories.** Specify the directories with `--add-dir`. When 2.1.20 added this support, it also required an environment variable:

```bash
CLAUDE_CODE_ADDITIONAL_DIRECTORIES_CLAUDE_MD=1
```

**You are adding an MCP server that lacks Dynamic Client Registration.** Slack is an example of such a server. Version 2.1.30 added pre-configured OAuth client credentials for this case, given with `--client-id` and `--client-secret` when running `claude mcp add`.

| Control | Kind | Release |
|---|---|---|
| `CLAUDE_CODE_ADDITIONAL_DIRECTORIES_CLAUDE_MD=1` | Environment variable | 2.1.20 |
| `claudeCode.usePythonEnvironment` | VS Code setting | 2.1.21 |
| `spinnerVerbs` | Setting | 2.1.23 |
| Reduced motion mode | Config option | 2.1.30 |
| `--client-id`, `--client-secret` | Flags on `claude mcp add` | 2.1.30 |